Claude Desktop 18.35363.0 or later delays its update check on devices that carry an agency's Claude for Government configuration profile, the managed settings pushed by the device management system. Where automatic updates are left on, the app doesn't check for updates until the user has signed in to Claude for Government. An administrator who needs such a device on a newer version before that sign-in has to deploy the new version themselves.